**`row.group.actor` paired with `row.usage.requests` (Python SDK)**

`row.group.actor` tells you who a row of usage is attributed to, such as a user, a service account, or an API key, and `row.usage.requests` gives that identity's request count. In Claude Platform's beta Usage and Cost Analytics API, grouping by `actor` and ordering by `requests` lists the busiest first. The SDK fetches later pages as the loop runs, so `limit=25` is only the page size.

```python
import anthropic

client = anthropic.Anthropic()

rows = client.beta.organization.analytics.usage.list(
    starting_at="2026-09-01T00:00:00Z",
    ending_at="2026-10-01T00:00:00Z",
    group_by=["actor"],
    order_by="requests",
    limit=25,
)

for row in rows:
    print(f"{row.group.actor}: {row.usage.requests}")
```